AI Fluency for Scientists (beta), the Claude Academy course for life scientists, is delivered in short lessons. A single lesson takes between 2 and 7 minutes. The format is largely practical: most lessons are hands-on exercises that the learner carries out in Claude, although not every lesson takes that form.